`allowed_hosts` decides whether web search and web fetch are of any use in a Claude Managed Agents environment with limited networking. The network limit extends to both tools, so an environment that sets no `allowed_hosts` leaves them returning no search results and no pages. The quickstart agent for the Anthropic Terraform provider (beta) runs in such an environment and therefore disables both in its `agent_toolset_20260401` entry:

```hcl
configs = [
  { web_search = { enabled = false } },
  { web_fetch = { enabled = false } },
]
```